**Are Client ID Metadata Documents really better than DCR for MCP, or just different? And is the design a dead end?**

SEP-991, the Model Context Protocol proposal created 2025-07-07, called OAuth Client ID Metadata Documents a strict improvement over Dynamic Client Registration (DCR). That claim covers the most common open-ecosystem use case, not every scenario. Where client and server already have a relationship, the proposal still regards pre-registration as optimal. The mechanism, in which the client ID is an HTTPS URL pointing to a JSON metadata document, is not treated as a dead end either. The authors noted it could be extended later to better support things such as OS-level attestations and `jwks_uri` values.